**I've written `MyBrowser` and `MyDesktop` drivers in Python, plus a URL policy and a `confirm` function. How do I wire it all to Claude Opus 5.6 with streaming?**

Open both beta toolsets in one `with` statement and hand them to the Claude Python SDK's tool runner:

```python
with (
    MyBrowser(backend, url_policy=url_policy) as browser,
    MyDesktop(display, confirm=confirm) as desktop,
):
    runner = client.beta.messages.tool_runner(
        model="claude-opus-5-6",
        max_tokens=1024,
        tools=[browser, desktop],
        messages=[
            {
                "role": "user",
                "content": "Copy the heading on example.com into the open text editor.",
            }
        ],
        stream=True,
        run_tools_eagerly=True,
    )
    for stream in runner:
        print(stream.get_final_message())
```

Here `backend` and `display` are what your two drivers operate on. Iterating over the runner yields streams, and `get_final_message()` gives you each response. Setting `run_tools_eagerly=True` allows a call to begin before the response has finished.